Once an app has made a pushed authorization request (PAR) for signing in with Claude, the PAR endpoint hands back a value, and the app passes that value along as `request_uri`. Without a preceding PAR, the parameter stays out of the request. Three further parameters stay out in every sign-in case, since this beta feature has no use for them: `user_profile_id`, `connection_type`, and `connection_auth_target`.